**Capability frontier as a stopping condition**

"Capability frontier" describes the limit of what the candidate Claude models can achieve on a given eval. A cost-reduction staircase walk, which steps through a grid of model tiers and effort levels, detects it through the top row. If no effort level on that top tier clears the pre-registered quality floor, the eval lies at or above the frontier. The migration is then a matter of quality and not of savings, so the right response is to end the cost search and report that finding.